Claude for Teachers was introduced by Anthropic in July 2026. It gave verified U.S. K-12 educators free access to premium Claude capabilities. Those capabilities include teaching skills grounded in learning science and a direct connection to academic standards in all 50 states, along with high-quality curricula that are mapped to those standards.